**Puzzled: my agent's `skills` array is empty, yet it followed a skill from our codebase that I never mentioned. How?**

Most likely the session mounted a GitHub repository that contains skills. Claude Managed Agents (beta) delivers skills by two routes: attaching them in the agent's `skills` array, or loading them from a repository mounted on the session through the `github_repository` resource. With the second route, the repository's root `.claude/skills` directory is scanned at session start, and each skill in `.claude/skills/<skill-name>/` becomes available. An empty array only rules out the first route. You didn't need to mention the skill either, since the agent automatically uses skills from both routes when they're relevant to the current task.